Workload Identity Federation, or WIF, targets three places where code runs: CI, servers, and clusters. It lets that code call the Claude API with short-lived tokens. Setup happens in the Claude Console and is carried out by an organization admin. Each identity provider, meaning a service that gives a workload a signed token saying what it is, has its own setup guide, GitHub Actions being one example.